Deciding which actions require sign-off, and keeping a record of what was done, are both addressed by one accounting plugin in the Claude marketplace. By its own description, the user picks the actions that need their approval, and completed work appears in a full audit log. These controls belong to the Intuit Accountant Suite plugin.